**Pulling Messages API usage from a shell**

To fetch an organization's Messages API usage from a terminal, put an Anthropic API key in the `ANTHROPIC_API_KEY` environment variable, choose an RFC 3339 start time, and run this command:

```bash
curl -G https://api.anthropic.com/v1/organizations/usage_report/messages \
    -H 'anthropic-version: 2026-10-21' \
    -H "Authorization: Bearer $ANTHROPIC_API_KEY" \
    -d 'starting_at=2024-10-30T23:58:27.427722Z'
```

All other query parameters, including `ending_at`, `bucket_width` and `limit`, are optional and are omitted here. The command reaches Get Messages Usage Report on the Claude API, a legacy endpoint. The Usage and Cost Analytics API, at `GET /v1/organizations/analytics/usage`, is the one meant for new integrations.